**Turning off tool calls that open apps in the chat**

An owner may want to prevent a certain tool call from displaying a live interface, like a dashboard or task board, inside members' Claude conversations. Those interfaces come from interactive connectors, and the particular tool calls that render them can be switched off. This ability belongs to Team and Enterprise plan owners, who find it under Organization settings > Connectors.